`multiagent`, the top-level field on `agents.create()` and `agents.update()` that declares a coordinator's roster, belongs on the coordinator only. Claude Managed Agents multiagent sessions (beta) support a single level of delegation. Any agent placed on the roster, the list of agents the coordinator can hand work to, must not define a `multiagent` field of its own. A reviewer or test writer on the roster is configured with its model, system prompt and tools, and without that field.